**`-32001` `Access token is required` (Zoom MCP Server)**

`-32001` paired with the message `Access token is required` is an MCP protocol error listed in the error reference of the partner-built Zoom plugin for Claude. It means the request carried no Authorization header, because the Zoom connector bundled with the plugin has no token. The listed fix has two parts: set `ZOOM_MCP_ACCESS_TOKEN`, then restart Claude Code or re-enable the plugin.

```bash
export ZOOM_MCP_ACCESS_TOKEN="your_zoom_user_oauth_access_token"
```